**The `jq` decode command for Workload Identity Federation JWTs**

This `jq` command decodes the payload of the JWT assertion that a workload sent to Claude Platform's Workload Identity Federation token exchange:

```bash
jq -rR 'split(".")[1] | gsub("-";"+") | gsub("_";"/") | @base64d | fromjson' <<< "$JWT"
```

With the claims visible, compare them against the issuer and federation rule in a fixed order. Begin with `iss`, continue to `aud`, then `sub` and each entry in the rule's `claims` map, then `exp`, `nbf` and `iat`. Finish by checking that the JWKS, the issuer's set of public signing keys, is reachable.